Some organizations must keep their most sensitive data in their own data centers because regulation and sovereignty rules require it, and Anthropic said Claude had not been available in those data centers before. At AWS re:Invent, Anthropic announced that it and AWS were putting Claude models on premises for the first time, with AWS deploying and operating the infrastructure at the customer's site. The offering is called Claude via AWS AI Factories.